A release manager asked Claude Code to put its bug findings on a pull request. She wants to know whether the comment really went up without hunting through browser tabs, and she doesn't want the author to get the same comment twice.

Ultrareview, the research preview cloud review run with `/code-review ultra`, answers this in the session. When a post to a `github.com` pull request finishes (Claude Code v2.1.227 or later), Claude reports one of three outcomes:

- **Posted**: Claude gives a link to the comment.
- **Already posted**: an earlier post of the same review already put the comment on the PR, so Claude links to the pull request instead of posting again.
- **Failed**: Claude explains why, and the findings stay in the terminal.

After a failure she still has the results and can post them to the pull request by hand.